**The `anthropic-sdk-go/bedrock` package**

`github.com/anthropics/anthropic-sdk-go/bedrock` is the Go package that connects Anthropic's client to Claude on Amazon Bedrock. Its `WithLoadDefaultConfig` option, handed to `anthropic.NewClient`, uses the default AWS credential provider chain. Messages are then sent with `client.Messages.New`. For Claude Opus 4.6 and other models numbered 4.6 or lower, pin the last major SDK version before API version `2026-10-21`, which those models don't support on Bedrock.

```go
import (
	"context"
	"fmt"

	"github.com/anthropics/anthropic-sdk-go"
	"github.com/anthropics/anthropic-sdk-go/bedrock"
)
// ...
	client := anthropic.NewClient(
		bedrock.WithLoadDefaultConfig(context.Background()),
	)

	message, err := client.Messages.New(context.Background(), anthropic.MessageNewParams{
		Model:     "global.anthropic.claude-opus-4-6-v1",
		MaxTokens: 256,
		Messages: []anthropic.MessageParam{
			anthropic.NewUserMessage(anthropic.NewTextBlock("Hello, world")),
		},
	})
	if err != nil {
		panic(err)
	}
	fmt.Println(message.Content)
```